**How should my callback handler branch when a post-timeout retry of the exchange fails with `invalid_grant`?**

Branch on whether the customer ended up linked. In Linked billing, a beta feature of Claude Platform OAuth, that error on a retry changes nothing. The Claude Console shows the state: the **Linked** status on your User profiles page (Admin role only) or **Linked customers** on your app's **Overview** tab.

If the customer isn't linked, begin the flow again from the pushed authorization request. If they are linked, your back end is missing the connection ID and OAuth tokens from the lost response. Recover them with a repeat approval when you requested only `billing:attribution`, or by unlinking and linking again when you also requested `offline_access`.